**Azure access checked out, yet no link appeared**

A software vendor sells a help-desk product in which its customers chat with Claude. Its admin connected an Azure subscription, saw the access check pass, and then found no link. Her instinct is to tear down the Azure setup and redo it.

She should leave it alone. When Claude Platform's Verification Portal verifies an Azure subscription but doesn't link it, access has already been verified, so the setup in Azure stays as it is.

The next step depends on who uses Claude. This vendor's own customers use Claude through its product, so the admin shouldn't link again. She contacts the Anthropic account team instead. An organization whose customers don't use Claude through its product goes by the message that the portal shows, such as “This subscription couldn’t be linked”.